"Building effective AI agents," a guide from Anthropic, describes its own frameworks and patterns as a solid foundation for building agents. It adds a qualification: the specific implementation that an organization arrives at will depend on three factors. These are the organization's risk tolerance, its resource constraints, and how ready it is for autonomous systems.